Platform Help is a service of the Medidata connector in Claude that gives Claude access to Medidata's Knowledge Hub, the documentation and FAQs covering Medidata's products. Users ask Claude how to use the products in the Medidata platform and can integrate the answers with their own internal documents and policies. All Medidata platform users can access Platform Help, unlike the connector's Site Ranking service, which is limited to Intelligent Trials/Study Feasibility subscribers.